**Do I have to write an input schema for bash in Anthropic's orchestration mode example, and who runs the commands?**

No schema is written, and your code runs them. The example, which builds a multiagent fan-out mode on the Claude API, uses the Anthropic-defined bash tool. The Python declaration has just two keys, a type and a name:

```python
BASH_TOOL = {"type": "bash_20250124", "name": "bash"}
```

That's shorter than the example's custom tools, `Workflow` and `report_findings`, which each spell out a `description` and an `input_schema`. Execution is local: when the model issues a bash call, the example's own handler runs the command with Python's `subprocess.run` on the machine where you started the script.